Background use of on-demand compaction (Claude API beta `compact-2026-09-04`) lets a conversation proceed while its summary is being produced. Turns taken during that time are sent against the full history, as though no compaction request were in flight. One condition applies: messages that have already been sent must not be edited, so the history only grows at the end while the signed `compaction` block is awaited.